chart_02 Revenue Growth in Task 4 (Chart Generation) of the initiating-coverage skill, in the `anthropics/financial-services` repository, is plotted from the Revenue row of the Income Statement tab in the financial model built during Task 2. Two related charts look elsewhere in the same model. chart_03 Revenue by Product reads the product breakdown on the Revenue Model tab, and chart_04 Revenue by Geography reads that tab's geography breakdown. Both chart_03 and chart_04 are mandatory.